Facing a screenshot of a dense financial table, an accountant cares about just two cells. Spelling out row and column names in every request to Claude is tedious.

He can highlight those cells in the image and let a short text question refer to them, a form of visual prompting. The Claude Cookbook vision best-practices notebook (May 8, 2024, with code set to `claude-opus-5-5`) sent a table image this way through the Anthropic Python SDK:

```python
content = [
    {
        "type": "image",
        "source": {"type": "base64", "media_type": "image/png", "data": base64_string},
    },
    {"type": "text", "text": "What’s the difference between these two numbers?"},
]
```

Here `base64_string` is the encoded .png file. The text named no figures, yet Claude identified North America's net sales for the twelve months ended December 31, 2023 ($352,828) and December 31, 2022 ($315,880), and computed the difference of $36,948.